Two teams at an insurance software firm both ship policy for Claude Code. Endpoint management owns a Mac profile and the platform team owns a file. Annika keeps a spreadsheet to track which lock-down switch lives where, because some only work from the top-priority source.

The `managedSourcesBehavior` merge opt-in addresses this. With it set to `"merge"`, Claude Code applies the strictest value that any managed source sets for every `allowManaged*Only` lock. That includes `allowManagedHooksOnly` and the effect of `allowManagedPermissionRulesOnly` on a developer's own rules, both of which need the winning source by default. This key is separate from `parentSettingsBehavior`, which governs settings passed by apps that launch Claude Code.

One kind of fleet works differently. Where `policyHelper` supplies managed settings, Claude Code reads the locks from the helper's output alone, so on those machines Annika has the helper output them.